A contractor auditing a virtual-events codebase is searching for old Zoom calls that have newer replacements and wants to know what each should become.

The SDK Upgrade Guide in the partner-built Zoom plugin, in Anthropic's knowledge-work-plugins GitHub repository, lists three deprecated method replacements, each tied to a particular SDK and version. In Web SDK 3.x, `ZoomMtg.init()` becomes `client.init()`. In Video SDK 1.8+, a lone `startVideo()` becomes `startVideo()` plus `renderVideo()`, because video rendering is now two-step. In Meeting SDK 2.x, `getMeetingUUID()` is replaced not by another method but by using the webhook payload.

The contractor can search the code for those three old names and match each hit to its SDK. The guide includes planning migration for deprecated APIs among the steps to complete before an upgrade.